An amateur astronomy planner already streams Claude's tool calls, but long observing schedules take a while to start appearing. The maintainer wants earlier output and fears that speeding it up means learning a new event format.

Fine-grained tool streaming on the Claude Messages API, enabled by setting `eager_input_streaming` to `true` on a user-defined tool in a streaming request, changes neither the events nor the assembly steps. Input still arrives as `input_json_delta` events carrying `partial_json` fragments. The code still starts an empty string at `content_block_start`, appends each fragment, and parses at `content_block_stop`, with or without the field.

The difference lies in what the planner may assume about the outcome. Since the server forwards fragments without validating them, the joined string might fail to parse as JSON, so the parse needs a guard.